**Q: Am I right that a SOX workpaper should show a pass or fail for each sampled item, and not only an overall verdict?**

That is right. In the layout from the audit-support skill of Anthropic's finance plugin, the test execution part records a pass/fail result for each sample item with the specific evidence examined. It also describes the population and its size, gives the sample selection details (the method and the items selected), and describes any exceptions in full.

The overall verdict goes in the conclusion, as one of four assessments: effective, deficiency, significant deficiency or material weakness. The conclusion also states the basis for that assessment, assesses the impact of any exceptions, and notes the compensating controls considered, if applicable.